**claude.ai login in products built on the Claude Agent SDK**

claude.ai login and claude.ai rate limits are not something third-party developers may offer for their products unless Anthropic has previously approved it. The restriction covers agents built on the Claude Agent SDK. Such developers should use the API key authentication methods instead: an Anthropic API key set as `ANTHROPIC_API_KEY`, or a supported provider, namely Amazon Bedrock, Claude Platform on AWS, Google Cloud's Agent Platform or Microsoft Foundry.